**When Amazon Bedrock says a Claude model doesn't exist**

An error from Amazon Bedrock claiming that a model doesn't exist can appear even when the model is real. Picture a request for Claude Sonnet sent from us-east-1 while the model is hosted in us-west-2; it will be rejected, and the message is cryptic about the reason. The cause is regional availability: AWS regions differ in which models they host, so a model ID used in a region lacking that model produces this failure.